The `x-should-retry` header is a Claude API response header whose value is `true` or `false`. When a response carries it, the Anthropic C# SDK follows the header instead of the status code in deciding whether to retry the request. A second header, `retry-after`, governs timing: the SDK waits as long as it says between attempts. Otherwise the SDK uses a short exponential backoff.